The agent behind a home-brewing club's website has finished its turn and saved several recipe cards as text files. Now the Node.js backend has to fetch their contents and log each name and size.

Claude Managed Agents (beta) captures files written to `/mnt/session/outputs/` through the Files API, so the TypeScript SDK can list them by session after the turn completes:

```ts
for await (const f of client.beta.files.list({
  scope_id: session.id,
  betas: ["managed-agents-2026-04-01"],
})) {
  if (!f.downloadable) continue;
  console.log(f.filename, f.size_bytes);
  const resp = await client.beta.files.download(f.id);
  const text = await resp.text();
}
```

`scope_id` limits the list to this session and needs both the explicit `betas` value and `@anthropic-ai/sdk` 0.88.0 or newer. The `downloadable` check skips files that were mounted as input. Outputs can take about 1-3 seconds to appear after `session.status_idle`, so retry once or twice on an empty result. Self-hosted sandboxes have no such directory.